Roughly 37% fewer tokens on complex multi-step workflows is the result that Anthropic reported from its own testing of one Model Context Protocol (MCP) client pattern. The number appears in "Building agents that reach production systems with MCP," published April 22, 2026. Under the pattern, raw tool results go to a code-execution sandbox for processing and the model's context receives just the final output. Its name is programmatic tool calling.